**Q: We've got a data room full of contracts to get through. I'm guessing Cowork is the Claude product for that rather than plain chat. Am I right?**

Yes. Anthropic's guide to Claude for the legal industry recommends Claude Cowork, the desktop application where Claude works across local files and connected apps, whenever the work spans multiple files, multiple apps or multiple steps. Reviewing every contract in a data room is one of its own examples.

The guide gives two others: comparing third-party paper against the firm's playbook, and drafting a PIA (privacy impact assessment) from a folder of prior assessments. Claude Chat, by contrast, is recommended when the work fits inside a single conversation, such as a research summary or an inline draft.